On her first day, Aisha unpacks a new laptop, installs Claude Code and starts a session while the office network is acting up. A warning says the company's settings failed to load, and she assumes some stored copy must be in force.

No stored copy exists yet. When Claude Code can't load an organization's server-managed settings and has no cached settings to apply, it runs the session without server-managed settings, and the "Remote managed settings failed to load" line reads `no remote policy applied`. That happens, for example, when the machine hasn't fetched settings yet, as with Aisha's laptop, or last fetched them more than 24 hours ago, as with a colleague back from a week off. For a network cause, Aisha checks that the laptop can reach `api.anthropic.com`.